Tomasz builds a maths tutoring tool and wants to save the model's reasoning next to each answer. His database ends up with only the last few words, because his code overwrites the saved text every time a new fragment streams in.

When the beta Claude Messages API streams a thinking block, each `thinking_delta` carries only an increment of text in its `thinking` field. The block's full `thinking` value is what results from concatenating those increments across successive `thinking_delta` events. Tomasz needs to append rather than replace. In Python, working on parsed events, he keeps one string per block, keyed by the event's `index`:

```python
thinking = {}
for event in events:
    if event["type"] == "content_block_delta" and event["delta"]["type"] == "thinking_delta":
        i = event["index"]
        thinking[i] = thinking.get(i, "") + event["delta"]["thinking"]
```